Elena joined a logistics company and set up Claude Code on her work laptop. She changed a setting in `~/.claude/settings.json`, then tried the project's `.claude/settings.local.json`, and the behavior stayed the same both times.

Her company may be using managed settings, which an organization deploys to the people who use Claude Code there. When an organization manages Claude Code, certain settings are decided for the user, and no entry in the user's own files alters them.

To check, Elena runs this command inside Claude Code:

```text
/status
```

The `Setting sources` line in the output names the managed source that applies to her. If the setting she is trying to change is one her organization decides, further edits to her personal files won't affect it.